**Design note: how the Claude Cookbook RAG guide evaluates a pipeline**

*Context.* Retrieval Augmented Generation (RAG) lets Claude use internal knowledge bases or support documents when it answers. Anthropic's Claude Cookbook guide on RAG, published July 2, 2024, includes an evaluation suite for such a system. This note records how that suite is arranged.

*Two separate measurements.* The suite is meant to go beyond "vibes"-based evals. It measures the retrieval pipeline on its own, and it measures end-to-end performance on its own, so each of the two has independent results.

*Five reported metrics.* Performance is expressed as average precision, average recall, average F1 score, average Mean Reciprocal Rank (MRR), and end-to-end accuracy. The first four appear as decimal averages, and end-to-end accuracy appears as a percentage.

*Position in the sequence.* The evaluation system is built right after Level 1, Basic RAG. Level 2, Summary Indexing, follows it, and Level 3, Summary Indexing and Re-Ranking, comes last. The gains that the guide reports are stated relative to the basic RAG pipeline.

*Cost of running it.* These evaluations are designed to mirror a production evaluation system, and that has practical consequences. They can take a while to finish. A full run may also come up against rate limits, depending on your usage tier. Anyone trying to conserve token usage should consider skipping the full end-to-end eval.